**I'm building a report from Anthropic's Terraform data source for effective spend limits. For rows involving a service, an RBAC group or a seat tier, what fields do I actually get? I keep guessing `id` and it's wrong.**

None of those three variants uses a plain `id`. In the Anthropic Terraform provider's `anthropic_effective_spend_limits` data source, each has one read-only String attribute with its own name:

- The `organization_service` variant has `service`.
- The `rbac_group` variant has `rbac_group_id`.
- The `seat_tier` variant has `seat_tier`, the same name as the variant itself.

These names hold under both `items.scope` and `items.source`, the two nested attributes on every row of the `items` list. A seat tier under the source, for example, is at `items.source.seat_tier.seat_tier`. The provider is in public beta, and breaking changes may come.